A physics tutor runs a small homework-help chatbot and keeps a browser tab open on Wolfram Alpha so she can paste computed values into the chat by hand. She wants the bot to fetch those values itself. The Claude Cookbook recipe "Using the Wolfram Alpha LLM API as a tool with Claude", published April 3, 2024, covers this setup. It gives Claude a tool, meaning a described function that Claude can ask the application to call. Claude sends a query to the Wolfram Alpha LLM API through that tool, receives the computed response, and uses it to answer the user's question. The recipe is written in Python with the Anthropic SDK, sets the model to `claude-haiku-5-5`, and has four steps: set up the environment, define the tool, interact with Claude, and try example questions such as "Calculate the square root of 1764."